**Checking images against written rules with Claude Opus 5.5**

A visual audit compares a set of images with a document that says what those images must look like. Claude Opus 5.5 can run this comparison for any folder of images and any written set of rules. Marketing assets can be checked against brand guidelines, UI screenshots against accessibility rules, and a batch of design exports against a style guide. The model holds the rules document and the images together and checks one against the other across the whole folder.

Small details usually decide whether an image complies: a hex value (the code that identifies a color), the version of a logo, or a line of legal text. Opus 5.5 reads images at high resolution, up to 2,576 pixels on the long edge, so such details come through clearly.

The model and the product make separate contributions. High-resolution reading is a property of Opus 5.5 itself, so a handful of files uploaded to a claude.ai chat with Opus 5.5 selected are read with the same quality. Claude Cowork supplies the scale. It gives the model the entire folder, with assets and reference documents together, the working context to process around 200 files in one task, and the option to schedule the job.

For a brand audit, the required context is a Claude Cowork project pointed at the folder that holds the brand-guidelines PDF, the legal sheet and the PNG or JPEG exports. Claude reads the guide and the legal sheet first, then checks every asset against them for off-brand colors, outdated logos and missing legal copy.